**Using a plugin marketplace that is already on your disk**

A marketplace stored locally can be read by Claude Code where it sits. Point the add command at a folder and Claude Code records a `directory` source; point it at a `.json` file and it records a `file` source. The path can begin with `./`, `../`, `/`, or `~/`, and Windows additionally allows `.\`, `..\`, and `C:\`. The command that takes these paths is `claude plugin marketplace add`.

```bash
claude plugin marketplace add ~/path
```